Two Argo CD behaviors decide which Secrets to leave out of the Application manifests for a Claude Enterprise MCP tunnel. First, Argo CD applies manifests only after the tunnel's setup component has run, so the setup token's Secret, `tunnel-setup`, is excluded. Second, a prune could remove a Secret that is in the manifests, so deployments that supply their own certificate authority (CA) exclude that CA's Secret, `tunnel-ca`, as well.